**I'm syncing Zoom Phone text conversations by session ID and also fetching session details. One scope or several?**

One scope name covers both, plus a third endpoint. The granular OAuth scopes reference in the Zoom plugin for Claude (anthropics/knowledge-work-plugins) maps "Sync SMS by session ID", "Get SMS session details" and "List user's SMS sessions in descending order" to `phone:read:sms_session`. Each of the three endpoints lists it in these forms:

```
phone:read:sms_session
phone:read:sms_session:admin
phone:read:sms_session:master
```

The descending-order endpoint is easy to misjudge, because it lists sessions yet uses this singular scope. The endpoints "Get user's SMS sessions" and "Get account's SMS sessions" use `phone:read:list_sms_sessions` instead.